A consultant inherits a half-finished trial plan from a colleague and, unsure where work stopped, starts the part on treatment and dropouts again. She worries about wiping out text that is already there.

Step 3 of Anthropic's clinical-trial-protocol skill, in the anthropics/healthcare repository, covers this case. If the metadata already shows `step_3_status` as "completed", Claude warns her and offers three choices:

```
Warning: Phase 3 appears to be already completed.
Metadata shows: step_3_status = "completed"

Would you like to:
  1. Skip Step 3 and continue to Phase 4
  2. Regenerate Step 3 (will overwrite Sections 6-7)
  3. Exit
```

The first option moves on to the fourth step. The second overwrites Sections 6-7, which cover the study intervention and discontinuation or withdrawal. Exiting would let her read `waypoints/03_protocol_intervention.md` before deciding.